**I assumed a 403 while fetching a proof would count as a config error in axt-verify. Why did I get exit code 1?**

When the Activity Feed has served you an Access Transparency event and the request for its inclusion proof is refused with `400`, `401`, or `403`, `axt-verify` counts that as a verification failure, status `1`. An inclusion proof shows that an event is committed in your organization's transparency log (beta). Status `1` also applies if the proof returned is for a `leaf_index` other than the requested one.

`axt-verify events FILE`, which checks events you already hold, adds one case: the latest checkpoint already covered the event's index when the check began, yet no proof arrived before the wait ended. Keep the state file and output, and report the failure to your Anthropic account representative or Anthropic support.